Two different needs point to two different features of the Claude apps. If Claude should follow a particular procedure whenever a matching request comes up, the feature that fits is a skill. If Claude has to get at a service or data that lives outside of Claude, it needs a connection to that service, and the feature that provides the connection is an MCP connector.